**Q: Where does Anthropic explain what it does with personal data? Is it all in the Privacy Policy?**

The Privacy Policy is one of three places. Anthropic explains how it handles personal data in:

1. its Privacy Policy,
2. its Data Processing Addendum, and
3. its Help Center articles.

Someone who reads only the Privacy Policy has seen one of the three. Anthropic names this set when it answers questions about GDPR and related issues, and the three together cover personal data that comes directly from consumers as well as data for which Anthropic acts as a processor for its customers.